**Comparing many regions in one script**

Finding the highest-revenue region takes one query per region and a total for each. On the Claude API, `claude-opus-5-6` can do this in Python inside the code execution container (`code_execution_20260120` or newer), calling your `query_database` tool from a loop over the list `regions` and filling the dict `results`:

```python
for region in regions:
    rows = json.loads(await query_database({"sql": f"<sql for {region}>"}))
    results[region] = sum(row["revenue"] for row in rows)
```

Arguments go in as a dict, `await` yields the tool's output, and `json.loads` turns it into rows. Afterward the script prints just the winning region. This is the batch-processing loop pattern of programmatic tool calling.